The `server_tool_use` block is how a call to the Claude API tool search tool opens in a streamed response. It arrives inside a `content_block_start` event that gives the call's `id` and the search tool's `name`. The search pattern follows in `content_block_delta` events of type `input_json_delta`, carried in the `partial_json` field.

```sse
event: content_block_start
data: {"type": "content_block_start", "index": 1, "content_block": {"type": "server_tool_use", "id": "srvtoolu_xyz789", "name": "tool_search_tool_regex"}}

event: content_block_delta
data: {"type": "content_block_delta", "index": 1, "delta": {"type": "input_json_delta", "partial_json": "{\"pattern\":\"weather\"}"}}
```